Greenhouse manager Ines commissioned a small server that reports growing conditions. Her dashboard code wants real numbers, but the reply must also carry its usual text, and her contractor is unsure how to deliver both.

The Model Context Protocol (MCP) specification, version 2026-07-28, shows a pattern for this in its example `CallToolResult`, the result of a `tools/call` request. The same data appears twice:

```json
{
  "resultType": "complete",
  "content": [
    {
      "type": "text",
      "text": "{\"temperature\": 22.5, \"conditions\": \"Partly cloudy\", \"humidity\": 65}"
    }
  ],
  "structuredContent": {
    "temperature": 22.5,
    "conditions": "Partly cloudy",
    "humidity": 65
  }
}
```

In `content`, the required unstructured result, a text block holds the data serialized as a JSON string with escaped quotes. In `structuredContent`, the optional structured result, the same values appear as a JSON object. The dashboard can read `temperature` as the number 22.5 from `structuredContent` without parsing the text.